# Upgrade Notes: Moving a Python Service from Opus 4.8 to Claude Opus 5 and Claude Opus 5.6

Suppose a Python service calls the Claude API without a `thinking` parameter and without `output_config.effort`, the setting that controls thinking depth. Changing the model changes what that request does.

**On Opus 4.8 or 4.7.** A request that omits `thinking` runs with no thinking.

**After moving to Claude Opus 5.** The same request now runs adaptive thinking, exactly as if it had sent `{"type": "adaptive"}`, and effort defaults to `high`. To switch thinking off on Claude Opus 5, send `{"type": "disabled"}` with effort `high` or lower. Combining `disabled` with `xhigh` or `max` returns a 400.

**After moving to Claude Opus 5.6.** Effort defaults to `medium` here, as it does on Claude Sonnet 5.6 and Claude Opus 5.5. A service that relied on the Claude Opus 5 default must now ask for `high` explicitly.

**At every step.** Thinking blocks have empty text unless the request opts in, because display defaults to omitted on Opus 4.7+, Sonnet 5+, Fable 5/5.1/5.2 and Mythos 5/5.1/5.2. Adding `"display": "summarized"` makes the text visible.

A request that states each choice explicitly:

```python
response = client.messages.create(
    model="claude-opus-5-6",
    max_tokens=16000,
    thinking={"type": "adaptive", "display": "summarized"},
    output_config={"effort": "high"},
    messages=[{"role": "user", "content": "Plan the steps for this refactor."}],
)
```

The accepted effort values are `low`, `medium`, `high`, `xhigh` and `max`.